Florists who finish connecting their Claude account to a bouquet-description app sometimes land on a red banner: "Connection failed, please try again." The app writes a sample description the instant setup ends and treats any refusal as a broken link. Some shop owners repeat the approval for nothing.

The cause is timing in Linked billing, the Claude Platform OAuth beta that bills Claude API requests to a customer's organization. Once your back end trades the authorization code for a connection (the code exchange), that connection can take about 10 seconds to start working. A request billed to the customer in that gap may be refused with `user_profile_billing_not_authorized`, which `/v1/messages` reports in `error.details.error_code`.

Record the time of the exchange. If this code arrives within the first 10 seconds, wait until they pass and send the request again. A refusal that persists after that needs troubleshooting as a separate problem.